**Jared Sires's advice to sellers**

Jared Sires built tools for Anthropic's sales team, including CLAFTS (short for Claude Drafts, a Gmail application that drafts replies to customer emails) and a Sales plugin for Claude Cowork. For sellers wondering whether they could build something similar, he offered three steps in Anthropic's June 5, 2026 article. They should open Claude Code, find one task that is slowing them down, and ask Claude how to build a solution for it.